**`agent(prompt, options)`**

`agent()` is the primitive that spawns one subagent in a Claude Code dynamic workflow, the JavaScript orchestration script Claude writes for tasks that need many agents.

```javascript
agent(prompt, options)
```

The subagent starts with a clean context and sees only the prompt string passed to it, nothing else. The `options` argument can set a label, a phase, a JSON schema for structured output, and a model.